Dust adopted the Model Context Protocol (MCP), the open standard Anthropic created for connecting models to tools, and operates as both an MCP client and an MCP server. In the client role, Dust's agents reach any compatible tool through one standard interface, whether creating an issue, updating a CRM record or querying a database, with no custom integration built for each. In the server role, Dust exposes its own agents and context to other MCP-aware systems.